"Our solutioning is good, but the designs look outdated" is how Vishal Virani summed up the constant feedback his company received from early users. Those users confirmed that generating a complete multi-page website from one prompt was the right approach, but they also wanted designs that felt current and intuitive. Virani is CEO and co-founder of Rocket, whose 35 engineers had concentrated on that kind of depth from the start, as Anthropic's case study recounts.